**Where does the Zoom plugin for Claude send you for Unity documentation?**

The partner-built Zoom plugin in the anthropics/knowledge-work-plugins repository includes a Video SDK skill, and that skill has a file called the Unity Reference Map. Under "Docs anchors" it lists two starting points for the Zoom Video SDK for Unity. The first is the integration docs at https://developers.zoom.us/docs/video-sdk/unity/. The second is the API reference index at https://marketplacefront.zoom.us/sdk/custom/unity/index.html. The two sit on different hosts: the integration docs are on developers.zoom.us, while the API reference index is on marketplacefront.zoom.us. The map itself is stored at `partner-built/zoom-plugin/skills/video-sdk/unity/references/unity-reference-map.md`.